**Our fallback model turned out to be dead**

*We keep `claude-sonnet-4-20250514` as a backup on the Claude API. The fallback path ran for the first time in ages and returned a 404. What happened?*

That ID is Claude Sonnet 4, and it was retired on the Claude API on June 15, 2026. Anthropic had deprecated it on April 14, 2026, in the same notice as Claude Opus 4. For a retired model, the Messages API returns a 404 `not_found_error`, which matches what you saw.

Change the fallback to the recommended replacement, `claude-sonnet-5-5` (Claude Sonnet 5.5), and test your application against it. To find other stale IDs that are sending traffic, export the CSV from the Usage page in Claude Console, which breaks usage down by API key and model.